**Q: I assume crm-autopilot fixes HubSpot fields as it finds problems and then tells me afterward?**

It works the other way around in the cleanup example for crm-autopilot, from Anthropic's Small Business plugin. While walking the cleanup checklist, the skill writes nothing to HubSpot. It first produces a numbered review list, and each item carries one of three outcomes: "Propose" for a suggested change, "Flag only — no change" for something noted but left alone, or "No action" when nothing needs doing. It then asks which items to approve. In the "Acme Q2 Expansion" scenario the list ends with: "Approve items 1, 2, 4, 6 to write? Or specify which ones." Writing starts only after the user answers.